Omar maintains the booking system of a chain of fitness studios on his own. One page of the app has become sluggish, and he does not know enough about CockroachDB to direct an investigation step by step. He would like to hand over the question and have it examined in depth.

For that case, the marketplace listing of the CockroachDB plugin for Claude Code recommends the plugin's DBA agent, an agent for database administrator work, to be used for autonomous deep-dive diagnostics. The listing describes the agent as having deep knowledge of CockroachDB distributed SQL internals, and it gives two example prompts. If Omar has found the query behind the page, he can use "Diagnose why this query is slow". If he has not, the broader "Check my cluster health and recommend improvements" fits better.